A purchasing lead dreads reading out, from memory, every vendor the plant may buy castings or fasteners from. The list already exists as a file, and the vendors are in the plant's ERP.

Step 8 of the `onboarding` skill in the Claude for Manufacturing plugin is written to spare her that. The step captures the standards the plant is certified to, its standard supplier quality clauses, its standard commercial terms, and its approved supplier list by commodity. The last item matters because the `supplier-quote-request` skill builds its candidate list from it. The skill tells Claude to ask for each existing list as a document rather than reconstruct it in conversation. Where NetSuite or Infor M3 is live as the ERP, Claude is told to read the vendor list from it and ask only which vendors are approved for what.